**`httpx2.alias_httpx()` and the Anthropic Python SDK**

`httpx2.alias_httpx()` is the startup call for applications whose tracing or mocking libraries patch `httpx`. It became relevant on August 20, 2026, when version 1.0 of the Anthropic Python SDK switched its HTTP layer to `httpx2`, a maintained fork of `httpx` with a compatible API.

```python
import httpx2

httpx2.alias_httpx()  # run at startup
```

The same release called for custom `http_client`, `Timeout`, and transport objects to be built from `httpx2`, and it left the `DefaultHttpxClient` helpers as they were.